**Ordering a machine for a tunnel: which platforms were covered**

Before requesting a machine to host a Claude Enterprise MCP tunnel, check its platform against the two that the December 15, 2026 release named: `linux/arm64` and `linux/amd64`. Either one matched both images of that release, numbered 3.0.0. Those images were the tunnel client `tunnel-client` at `v0.4.9` and the proxy `tunnel-gateway` at `v1.0.0`.